Claude Opus 5.6, Claude Sonnet 5.6 and Claude Haiku 5.5 each provide a 1M-token context window, 128K maximum output and a `medium` default for the effort parameter on the Claude API. They differ as follows, with prices given as input / output per million tokens:

| Model | Price | Thinking | Knowledge cutoff |
| :---- | :---- | :---- | :---- |
| Opus 5.6 | $4 / $20 | Adaptive (always on) | Oct 2026 |
| Sonnet 5.6 | $2 / $10 | Adaptive (always on) | Oct 2026 |
| Haiku 5.5 | From $0.10 / $0.50 | Adaptive | Jun 2026 |